`params` and `result`, the last two arguments of `client.Post(ctx, path, params, &result)` in the Anthropic Go SDK, each accept four kinds of value when calling an undocumented endpoint.

- `params`: an `io.Reader`, a `[]byte`, an object that `encoding/json` can serialize, or a "...Params" struct defined in the library.
- `result`: a `[]byte`, an `*http.Response`, an object that `encoding/json` can deserialize into, or a model defined in the library.

```go
var params map[string]any
var result []byte
err := client.Post(context.Background(), "/unspecified", params, &result)
```